A Claude Console role that can manage MCP tunnels is required for the quickstart of this Claude Platform research preview, which connects Claude to a private MCP server. The machine used for the test needs Docker, Docker Compose and outbound internet access. It also needs OpenSSL 1.1.1 or later, which comes preinstalled on macOS and most Linux distributions. Windows users install OpenSSL separately and make sure that the `openssl` binary is on the `PATH`.